**Which effort level should I pick for Claude Sonnet 5.5?**

*Hi all, I'm new to the Claude API. I see five effort levels for extended thinking and have no feel for them yet. Should I just turn it all the way up?*

Begin with `"high"`, which is the default on Claude Sonnet 5.5. Effort controls how hard Claude thinks before it answers, and you set it through `output_config={"effort": ...}` on the Messages API request. Move away from the default in either direction when you have a reason:

- Drop to `"medium"` or `"low"` when a fast, cheaper response matters more to you than depth of reasoning.
- Reach for `"xhigh"` or `"max"` on your hardest problems.

Turning effort all the way up for everything gives away latency and cost in exchange for depth, so keep the top two levels for the problems that need them.